An eval script that lives on your machine is still within reach of an agent in Claude Managed Agents, and so is the `gh` CLI using your host's authentication. The approach used for third-party APIs carries over unchanged to whatever requires host-side auth or host-side binaries. The agent requests the action, and the process consuming the session's event stream carries it out once allowed and sends back the output. The mechanism is a custom tool executed by that process, the orchestrator.